**Claude for Legal in Claude Code**

Claude for Legal, the `anthropics/claude-for-legal` repository of legal plugins, installs in Claude Code in four stages: add the marketplace, install plugins, restart Claude Code, and run setup for every plugin installed. The marketplace argument is the repository's absolute path or a GitHub URL.

```bash
/plugin marketplace add <path-to-this-repo>
/plugin install commercial-legal@claude-for-legal
# restart Claude Code, then:
/commercial-legal:cold-start-interview
```

The setup step is a cold-start interview that belongs to each plugin separately. Later updates come through `/plugin update`.